**Security briefing for a self-hosted Claude Managed Agents database restore**

Four parts of a restore touch secrets or safeguards, and each has a matching action.

*The backup key.* The backup file, `cma_server-<old-version>.dump.age`, is encrypted. Its backup key, `cma-backup.agekey`, was created along with it when the database was backed up, and the restore needs both. Decryption uses the `age` encryption tool, version 1.4.0 or later, and the output is piped straight into `pg_restore`:

```bash
age -d -i cma-backup.agekey cma_server-<old-version>.dump.age
```

*The second database.* The backup is loaded into a newly created database, and any PostgreSQL role can connect to a new database and read its live session text. Where the current database restricts `CONNECT` or has default privileges, apply those settings to the second database right after creating it.

*Values in the operator's terminal (Docker Compose only).* Compose passes Anthropic variables from the terminal to the server, and the server uses them for model calls. A separate variable can switch idle cleanup back on after it was turned off for the restore. Clear all four in the terminal that runs every `docker compose` command:

```bash
unset ANTHROPIC_BASE_URL ANTHROPIC_API_KEY ANTHROPIC_AUTH_TOKEN
unset CMA_SANDBOX_WORKSPACE_KEEP
```

*Pauses and grants.* Agent pauses set after the backup are lifted by the restore, and pauses from risk detection are no exception. Follow the "Keep a pause through a database restore" procedure unless you are sure that, since the backup, no agent was paused and no sandbox was force-stopped. That procedure returns to the normal restore steps. A deployment that uses workload authorization grants has one more risk, because a restore can remove the grants' credentials. Read the rollback rules for grants before starting.